**Where on my organization's Group mappings page do I enter the SCIM URL and token for Claude for Government? And how do I send a group to the right organization from there?**

Neither is done on that page. The SCIM connection, meaning the base URL and secret token for directory provisioning, is configured once for the entire tenant. It lives in the tenant portal, on the Identity and access page, under SCIM provisioning. Routing directory groups to organizations is on the same Identity and access page, under Provisioning rules. An organization's Group mappings page comes into play after the SCIM connection exists: it maps the synced groups to seat tiers and roles for that organization's members.